**Opening up a key leaves archived values blocked**

An owner archives the value `Pilot` on a tag key's list and later loosens the key so it no longer demands predefined values. `Pilot` is still refused afterward. The list survives behind the scenes, with its archived entries in force, while the Claude Admin API's beta project tag endpoints stop returning it. This is the behavior of a project tag key that was switched to **Any value**.